**When did `delivery_health.traces` show up?**

*Short one: which Anthropic Python SDK version gives me `delivery_health.traces` on a telemetry destination?*

Version 2.20.0, dated 2026-12-10, added `delivery_health.traces` to beta telemetry destinations. It matters if you plan to upgrade further. Version 2.22.0 (2026-12-16) added support for telemetry destinations outside beta and removed deprecated fields from the beta resource, so from that release you read `last_error`, `last_error_at` and `last_success_at` under `delivery_health.traces` instead of directly under `delivery_health`. Code that still looks for those three fields at the old level needs to move to the nested location before it runs on 2.22.0 or later.